**Q: We're leaving Amazon Bedrock for the Claude API, and our computer use agent runs on Claude Mythos 5.2. Does the tool declaration travel with us?**

Not if it uses `computer_20251124`. That earlier computer use tool, which Claude Opus 5 accepts with its beta header, works with Claude Mythos 5.2 and Claude Fable 5.2 on Amazon Bedrock only. On every other platform, the Claude API included, those two models return a 400 error for it.

For the move, declare `computer_toolset_20260801` in its place. Swapping the name is only part of the work, because your agent loop also has to be updated for the toolset.